**Preparing a directory that Claude Code loads in place**

A tool that generates a Claude Code plugin for in-place loading has to ship the plugin's Node.js packages itself, inside `node_modules`, because Claude Code won't run its dependency install step for such a plugin. The tool also needs to check its top-level symlinks: one that targets a location outside the directory it prints makes installation fail. These two rules apply to link mode, the `"mode": "link"` option of a `command` plugin source, in which a shell command prints the plugin directory's path. Windows users can't install plugins in this mode.